**When to shrink a database dump or a photo for Claude**

The safe moment to cut down a large query result or resize a photo is before Claude first receives it. Once that content is in the conversation, leave it as it was sent. On Claude models with preserved thinking, clearing, trimming, or re-encoding it in your own code alters the history that later thinking depends on, so that thinking is invalid. The mechanism that catches this is the prefix check, and a request that fails it can return a 400 error from the Claude API.